**Which stop reasons prove the agent saw the run finish?**

*Claude Managed Agents beta, dynamic workflows. I've seen four different stop reasons on `session.status_idle`.*

Only `end_turn` says anything about it. When a workflow run ends, the server sends the agent an ending notice, and idles with `requires_action`, `budget_reached` or `retries_exhausted` don't reveal whether the agent has read it. A basic run-following loop stops at `end_turn` with no run open and keeps waiting at every other idle, as in this branch written for the Python SDK:

```python
case "session.status_idle":
    if not open_runs and event.stop_reason.type == "end_turn":
        break
    # Any other idle: still waiting.
```

Here `open_runs` holds the IDs of runs that haven't ended. Nothing in that branch deals with `budget_reached` or `retries_exhausted`, so write that handling yourself.